System prompts can't be recovered from the transcript of a Claude session that ran on a user's machine. When a Claude Enterprise organization calls the Compliance API's local session messages endpoint, a placeholder takes the prompt's place, normally one for each session and none when the session has no available content. You can recognize it by its `user` role, its `provenance` of `{"type": "synthetic_marker"}`, and a `text` block with `truncated: true` that reads `[system prompt content not shown]`.